**Q: Our team is tired of review bots that nag about style and old code nobody touched. What kinds of findings does Anthropic's Code Review Plugin leave out?**

The plugin's `/code-review` command treats six kinds of finding as false positives and filters them out:

- pre-existing issues that the pull request did not introduce
- code that looks like a bug but isn't
- pedantic nitpicks
- issues that linters will catch
- general quality issues, unless they are covered in CLAUDE.md
- issues that carry lint ignore comments

CLAUDE.md files are the repository's guideline files, which the plugin checks changes against. A general quality concern escapes that particular filter when your CLAUDE.md covers it.